**Finding yourself and the other participants**

User objects in the Zoom Video SDK for Linux come from the session. For the current user, `getMyself()` gives one `IZoomVideoSDKUser*`. For a list, `getAllUsers()` or `getRemoteUsers()` gives an `IVideoSDKVector<IZoomVideoSDKUser*>*`. The session itself is an `IZoomVideoSDKSession*` obtained with `sdk->getSessionInfo()`, and `sdk` is the `IZoomVideoSDK*` produced by `CreateZoomVideoSDKObj()`.

```cpp
IZoomVideoSDKSession* session = sdk->getSessionInfo();
IVideoSDKVector<IZoomVideoSDKUser*>* remote = session->getRemoteUsers();
IZoomVideoSDKUser* myself = session->getMyself();
```